For a direct connection from Claude to a local installation of IronFlock, rather than to IronFlock in the cloud, there is an extra plugin to add. It is not required: the IronFlock plugin in the Claude marketplace handles the cloud connection through browser sign-in, and this second piece is offered as an optional addition. Its name is IronFlock Appliance.